**Q: Do I have to supply a name and description for a custom model entry in Claude Code, or is the ID enough?**

The ID in `ANTHROPIC_CUSTOM_MODEL_OPTION` is enough to add the entry to the `/model` picker. Both `ANTHROPIC_CUSTOM_MODEL_OPTION_NAME` and `ANTHROPIC_CUSTOM_MODEL_OPTION_DESCRIPTION` are optional, and each has a fallback.

Without a name, the entry shows the model's name when Claude Code recognizes the ID, and it shows the model ID itself otherwise. Without a description, Claude Code uses `Custom model (<model-id>)`. For example, an ID of `my-gateway/claude-opus-5-5` with no description set would be described as `Custom model (my-gateway/claude-opus-5-5)`.